# A pairing session on streamed structured output in PHP

Two developers are extracting a person's details from a letter with the Claude API and the Anthropic PHP SDK (v0.5.0 or later). `Person` is their `StructuredOutputModel` class, which describes the JSON they expect. `$stream` comes from `$client->messages->createStream`.

**Ines:** I'm appending every text delta to a string so that I have the full reply at the end.

**Tobias:** Drop the string. `Anthropic\Lib\Streaming\MessageAccumulator` rebuilds the message for you, and you get the stop reason, the usage and any tool input, parsed, along with it. Tool input that isn't valid JSON comes back empty, so validate it if we ever add tools.

**Ines:** How do I drive it?

**Tobias:** Get one from the static factory, give it every event, check that the stream finished, and then ask for the message.

```php
use Anthropic\Lib\Streaming\MessageAccumulator;

$accumulator = MessageAccumulator::forMessages();
foreach ($stream as $event) {
    $accumulator->accumulate($event);
}
if (!$accumulator->isComplete()) {
    throw new RuntimeException('Incomplete response');
}
$message = $accumulator->message();
```

**Ines:** That runs, and `isComplete()` passed, so the stream didn't end early. But `parsedOutput()` on the message gives me `null`. Did the request fail?

**Tobias:** The `null` tells you nothing about the request. An accumulated message returns `null` from `parsedOutput()`, so for a streamed response the parsing of structured output is left to us.

**Ines:** Then where is my `Person`?

**Tobias:** The JSON is in the message's text block. With that block in `$block`, decode its text and hand the result to the class:

```php
$person = Person::fromArray(json_decode($block->text, true));
```

**Ines:** And the `true` makes `json_decode` return an associative array, which is what we pass to `fromArray`.